An exact-tree assertion on a mod's `ui.render` output has to contain `part: { plugin }` on the mod's Box or Text root, where it identifies the mod, when run under Claude Code 2.1.299 or later. A call to a `$` method served by a mod also fails once ten seconds pass without an answer, the same timeout a session applies. Both behaviors came to the `claude plugin test` command in the October 14, 2026 release.